No edits, no deletes, no permission changes and no external endpoints: those were the limits on an agent that had reads everywhere and whose writes stopped at new documents and Slack messages. It also took in no untrusted content, since company logs and internal Slack both sat inside the trust boundary. Planting malicious instructions would therefore have taken a compromised account or an insider, and an anonymous attacker would not have sufficed. These are the answers that Jason Clinton, Anthropic's Deputy CISO, reports for two of his four risk questions as applied to Anthropic's incident response agent, in his CISO's guide to agentic AI.